# Authenticating a raw HTTP request to Claude Managed Agents

Claude Managed Agents is a beta part of Claude Platform, and a request to it carries three pieces of header information. Two are common to every endpoint, and the third depends on which resource the request touches.

The first is the `anthropic-version` header, which holds a dated API version such as `2026-10-21`. The second is the API key, which can travel in either of two forms: in an `x-api-key` header, or as `Authorization: Bearer <key>`. The SDK releases that send version `2026-10-21` choose the Bearer form.

The third is `anthropic-beta`, the header that opts a request into a beta. For agents, environments, sessions, vaults, deployments and deployment runs, a complete header set looks like this:

```
anthropic-version: 2026-10-21
Authorization: Bearer <key>
anthropic-beta: managed-agents-2026-04-01
```

Memory stores are the exception. Their endpoints take a different beta value, which replaces the general one:

```
anthropic-version: 2026-10-21
x-api-key: <key>
anthropic-beta: agent-memory-2026-07-22
```

A memory store request that carries both `managed-agents-2026-04-01` and `agent-memory-2026-07-22` is rejected with a 400 error.

The Files API and the Skills API have left beta, so calls to them need the version header and the key but no `anthropic-beta` value.

Developers who use an SDK rarely write the beta line themselves. The SDK adds `managed-agents-2026-04-01` to calls under `client.beta.agents`, `environments`, `sessions`, `vaults`, `deployments` and `deployment_runs`, and it sets `agent-memory-2026-07-22` on calls under `client.beta.memory_stores`.